# The Delete Environment endpoint in the Claude API (beta)

An environment in the Claude API's beta environment endpoints is a resource addressed by an identifier such as `env_011CZkZ9X2dpNyB7HsEFoRfW`. When an application is finished with one, it removes it through the Delete Environment endpoint:

```
DELETE /v1/environments/{environment_id}
```

The operation deletes the environment that the ID names and answers with a confirmation of the deletion.

## What the request carries

The target is chosen through the URL. The endpoint has one path parameter, `environment_id`, a string, and the value placed there decides which environment is deleted.

Three headers are accepted, and all three are marked optional:

| Header | Type |
|---|---|
| `anthropic-version` | string |
| `anthropic-beta` | array of `AnthropicBeta` values |
| `anthropic-workspace-id` | string |

`anthropic-beta` is the only one of the three that is typed as an array. The other two each hold a single string.

## What the response carries

The confirmation is an object called `BetaEnvironmentDeleteResponse`, and it has three fields. The `type` field states the kind of response. Its value is `"environment_deleted"`, which is also its default. The `environment_id` field holds the environment identifier, under the same name as the path parameter in the request. The third field, `id`, also holds the environment identifier, but it is deprecated in favor of `environment_id`.

These three fields are the whole object, so a caller learns from it that a deletion took place and which environment it applied to.